Each Monday, an event planner gets her weekly plan from Claude as a Word document, then retypes it into Notion, where she keeps her work.

Claude can put the plan elsewhere directly. Besides a Word document, it can save a weekly plan as a spreadsheet, add it to a Notion workspace or send it as a Slack message to herself. A file is convenient for reference, but to have the plan in tools she uses daily, she enables the connectors for those tools (the links that give Claude access to them) and asks Claude to output there instead. With the Notion connector enabled, she ends her planning request with "Add the plan to my Notion workspace."